The Corporate Development (Corp Dev) tear sheet template, a target evaluation profile in the tear-sheet skill of the S&P Global plugin, carries this instruction for Claude: "Do not include a Management Team table." It gives two reasons. No S&P Global tool returns executive data, a point for which it refers to the skill's Data Integrity Rule 10. In addition, the template warns that management names drawn from training data will be stale. The plugin is in the anthropics/financial-services repository.